When the same Claude both writes a skill and runs it, it already has full context, which makes the test weaker than one carried out by independent subagents. On Claude.ai that trade-off is accepted because subagents don't exist there: Claude works through the test prompts sequentially, following the skill's SKILL.md itself, and does no baseline runs. The result is described as "a useful sanity check", with review by the human making up for the lost rigor. That judgment and procedure come from skill-creator, a skill in the anthropics/claude-plugins-official repository.